Rows where opening balance plus inflows, less outflows and fees, misses the closing balance are marked False in a TRES Finance column called Safety Check. Under the tres-report-analyzer playbook in the TRES Finance plugin for Claude Code, Claude lists those failures by asset, wallet and gap, alongside the row total and pass rate. It adds the five assets with the most absolute inflow, the five with the most absolute outflow, and the overall volume of internal transfers. This checklist covers the raw_data tab of the Asset Roll Forward report, type code `ASSET_ROLL_FORWARD`.